Aisha's company sells event-planning software, and she wants each customer to have an agent inside the product, working with that customer's own connected accounts.

For customer-facing agents, Anthropic's launch-your-agent skill describes a pattern in which the founder's app calls the Claude Managed Agents API itself. The app creates a session per user, or per job, a session being a run of the agent with its event log. Credentials live in a vault per end user, identified with `metadata.external_user_id`. Webhooks tell the app when work completes.

The visible part is Aisha's own UI, and it has three duties. It streams events, it shows outputs, and it surfaces `always_ask` confirmations, the requests that an agent raises when its permission policy requires approval before an action. The pattern comes from question 8 of the skill's interview, which asks who uses the agent and where they interact with it.